**Is this one-liner acceptable in an Agent Skill script?**

```python
def process_file(path):
    return open(path).read()
```

*It's short, and if it throws an exception Claude will see it anyway.*

That function is the standard bad example for scripts bundled in an Agent Skill, the instruction-and-file packages that Claude loads for a task. If the file is missing or unreadable, the function simply fails and leaves Claude to figure out what to do.

The principle it violates is called "Solve, don't defer": a Skill's scripts should handle error conditions themselves and not hand them to Claude. For this function, that means catching the likely failures, such as `FileNotFoundError` and `PermissionError`, and deciding in the code what happens in each case.